An agent's configuration and the OAuth token held for it as a vault credential end up under different keys on Claude Platform. The credential value stays with Anthropic's key. The configuration goes under the customer's key, together with environments, webhooks, and sessions with their events. This split describes Claude Managed Agents, in beta, for an organization using customer-managed encryption keys (CMEK).